A legal assistant signs for court papers that demand company records on a very short deadline. The lawyer she supports is travelling, and she asks whether the team's standard wording can go out as it is.

It can't, according to the legal-response skill in Anthropic's Legal Productivity Plugin. For subpoenas and other legal process, handled with `/legal-response subpoena`, the skill says the response "ALWAYS requires counsel review" and that templates are starting points only.

The skill also lists four further escalation triggers for this category, meaning signs that a templated response should not be used:

- privilege issues identified
- third-party data involved
- cross-border production issues
- an unreasonable timeline

If her deadline is unreasonable, it meets the last of these triggers. Even with none of the four present, counsel has to review the response.